**Building a custom plugin with Claude Cowork**

Claude Cowork can build a plugin together with a team whose workflow doesn't fit any existing one. A plugin is a packaged set of skills built around a job. Cowork bundles the skills that the workflow needs, includes any connectors it depends on, and packages the result for easy installation into the user's instance of Cowork.